**Q: If a department head runs a smart report as a delegate in Claude Enterprise, will it show them individual people's emails?**

That depends on an organization setting. The attributed view of a smart report, which is the view that shows user emails and session IDs, appears only when your organization's **Allow attribution to individual users** setting is on. With the setting off, the delegate doesn't get that view. Reports run by delegates, the non-admins given access to specific groups, departments, or cost centers, are also covered by the same privacy guardrails as other smart reports. Even with attribution on, smart reports should not be used to evaluate individual performance or make employment decisions.